Front-end developer Chidi has a research assistant that prints Claude's whole reply as one wall of text. Testers say they cannot tell where the online information came from, and he needs a layout that shows it.

Responses from Claude's built-in web search tool in the Claude API come in block types designed for specific UI rendering. Chidi renders text blocks as regular content. He displays the web search results as a list of sources at the top. He shows citations, the text that supports Claude's statements, inline with the answer, each with the source domain, page title, URL and quoted text. Laid out this way, the page helps users understand how Claude arrived at its answer and makes the sources transparent. The organization has to enable the Web Search tool at https://platform.claude.com/settings/capabilities before using it.